The Voltn connector for Claude, which links Claude to the European file sharing platform Voltn, offers three ways to find a document: by its name, by its full text or by its meaning. Searches can also be narrowed with date filters. The example request given in the connector's marketplace listing is "the contracts updated last month".